**"Remember for this channel" in Claude Tag**

The phrase "remember for this channel" tells Claude Tag to save what follows to channel memory, the store of what Claude retains for a Slack channel. A role saved this way applies to everyone's threads and is not limited to the sender's. For a triage role, which acts when someone tags Claude on a request, tell requesters to include `@Claude` when they post. Pin that convention or add it to the channel topic.